AWS Console sign-up for Claude Platform on AWS, the Claude API run by Anthropic and accessed with an AWS account, provisions a new Anthropic organization every time. That organization is tied to the AWS account that signed up. It stands apart from whatever the company already has with Anthropic, and this includes a Claude Enterprise organization procured through AWS Marketplace. Conversion is not offered: an existing organization, such as a first-party Claude API organization, can't become a Claude Platform on AWS organization.